**Identity and connector policies in the unified Claude experience**

The unified Claude experience, which merges Chat and Cowork for Claude Enterprise, inherits the organization's identity controls. SSO (SAML/OIDC), SCIM provisioning, and tenant restrictions apply, and there is no separate sign-in. Connector policies, meaning Blocked, Needs approval, and per-role restrictions, are enforced by Anthropic on every remote connector call. The enforcement takes place outside the cloud sandbox where Claude runs code and works with files.